**Making sure Claude Code has stopped on a disallowed SSH host**

Stopping the processes directly on the host is the way to be certain that remote Claude Code work is over after Claude Desktop loses permission to use that host. The reason is timing. If the user's device wasn't connected to the host at the moment it picked up the new list of permitted hosts, Claude Code keeps going there as it does whenever a connection drops. Editing `sshHostAllowlist` alone therefore doesn't guarantee that the work ended.